Genealogy records at a family-history website pass through two codebases: a Ruby storefront and a Rust indexer. Both will call Claude, and the lead engineer has budgeted a week per codebase to write request plumbing that shows replies as they arrive, resends failed calls and sorts out error responses.

That plumbing ships inside Anthropic's client SDKs for the Claude API. Streaming, retries and error handling are built in, so the engineer can install a library for each language and skip the home-made layer. Anthropic publishes official SDKs for many popular languages, including Python, TypeScript, C#, Go, Java, PHP, Ruby and Rust. Both of this site's languages are covered, with one caveat for planning: the Rust SDK is labeled beta. The storefront adds its SDK with `bundle add anthropic`, and the indexer adds its own with `cargo add anthropic` and `cargo add tokio --features macros,rt-multi-thread`.